**Do I have to design a shopping assistant on Claude from a blank page?**

*We run an online store. I'd like one agent that helps buyers, and later maybe another for the seller side. Hoping there's code I can study.*

You can start from existing code. The commerce agent guide on Claude Platform shows how to build both kinds, shopping agents and merchant agents, from an open-source blueprint.

The blueprint runs on all three paths for building with Claude. With the Messages API, you write the agent loop and run your own tools and infrastructure. With the Claude Agent SDK, the loop and tool execution are provided in a process you operate. With Claude Managed Agents, Anthropic hosts the loop, tool execution, and runtime.